**Are there named constants for Claude Opus 5.6, so I don't have to type the ID by hand?**

Yes, several Anthropic SDKs define one, each in its own style:

- C#: `Model.ClaudeOpus5_6`
- Go: `anthropic.ModelClaudeOpus5_6`
- Java: `Model.CLAUDE_OPUS_5_6`
- PHP: `Model::CLAUDE_OPUS_5_6`
- Ruby: `Anthropic::Model::CLAUDE_OPUS_5_6`

C# and Go use mixed case, while Java, PHP and Ruby use uppercase with underscores. Pass the constant as the model in your Messages API request. In Python and TypeScript, you can give the model as the string `"claude-opus-5-6"`, as this TypeScript call does:

```typescript
import Anthropic from "@anthropic-ai/sdk";

const client = new Anthropic();
const message = await client.messages.create({
  model: "claude-opus-5-6",
  max_tokens: 1024,
  messages: [{ role: "user", content: "Hello, Claude" }]
});
```